**Q: I'd assume "How are you thinking about AI?" is a fine opener for a sales tear sheet built with the S&P Global plugin. Would it pass?**

It would fail. The Sales/BD template of the S&P Global tear-sheet skill uses that exact question as its example of a generic one. Its validation test requires each conversation starter to contain at least one specific number, date, product name or initiative name drawn from the tear sheet, and a question that could apply to any company in the sector doesn't qualify. The template's illustrative contrast is: "Your CEO mentioned $1B in AI investment since 2018 and 20% adoption of the iLEVEL auto-ingestion feature — how is that changing your analysts' workflows?" A question like that is specific and demonstrates preparation.